`agent.mcp_tool_use` and its built-in counterpart `agent.tool_use` carry confirmation requests in Claude Managed Agents (beta). When one has `evaluated_permission` equal to `ask`, your client must answer it. A loop with a branch for `agent.custom_tool_use` alone never answers them, so add a branch if your agent's built-in or MCP tools ask for confirmation. Make that branch decide each call. If it allowed everything, the `always_ask` permission policy would behave like `always_allow`.